Ben handles monitoring for a shipping startup. His log collector decides whether a line is an error or a warning by reading the level from a field, and he needs the operational logs of the company's Claude apps gateway in a form it can sort.

Claude Code 2.1.319 added a JSON log format to the Claude apps gateway. Ben turns it on with:

```
CLAUDE_GATEWAY_LOG_FORMAT=json
```

The gateway's operational log lines then become JSON with three fields: `severity`, `time` and `message`. The option was added for log collectors that read the level from a field, so Ben points his collector at `severity` for the level, `time` for when the line was written and `message` for its text.